How long should a Claude support chatbot's replies be, how detailed, and in what tone? Drafting the real wording of a model conversation between a customer and Claude can help answer those questions. The draft extends an outline of how and when customers engage with Claude, which also helps reveal the solution's technical requirements. Anthropic calls this outline the ideal customer interaction and recommends producing it before building begins.